# Code review: adding the Claude Security plugin's GitHub Actions job

**The pull request:** it adds the Claude Security plugin's job to the workflows and deletes the team's static analysis and dependency scanning jobs. The description reads, "The AI scan makes these redundant." The new step pins version 0.13.1:

```yaml
uses: anthropics/claude-plugins-official/plugins/claude-security@0fbfda5a91f4adc311daca25acc99132f40f0b6e
```

**Comment 1, blocking: restore the deleted scanners.** The plugin doesn't replace existing source-code security tools. It reasons about code the way a human security researcher would, and that complements the deterministic checks we'd be removing. Our CI scanners are what give us language-specific rules, supply-chain checks, and policy enforcement. The plugin is meant to run alongside static analysis, dependency scanning, and code review.

**Comment 2, blocking: confirm who can push.** This job is the deep scan for pull requests, a multi-agent scan of the changes. It belongs only in a repository where we trust everyone with push access. Anyone who adds text or code to a pull request's branch can steer the scan, have it run that code, and make it send model requests on the job's credential.

**Comment 3: check visibility.** Were this repository public, the job's review, summary, or report artifact could disclose a live vulnerability. Scanning in a Claude Code session keeps findings private.

**Comment 4: this isn't Code Review.** The description uses the names interchangeably. Code Review is a separate pull request tool for Team and Enterprise plans. It runs a multi-agent review of both correctness and security with full codebase context. The two are different layers that act at the same stage.